Jonas wants his invoice viewer to look as if it belongs in Claude, so he has been taking screenshots, sampling colors with an eyedropper, and pasting hex codes into his stylesheet.

That workaround is unnecessary for an MCP App, which is an interactive interface that appears within Claude's conversation. MCP Apps automatically receive style variables from the host client, delivered as CSS custom properties. A developer references them to create an interface that feels native to Claude:

```css
.my-app {
  background: var(--color-background-primary);
  color: var(--color-text-primary);
  font-size: var(--font-text-md-size);
  line-height: var(--font-text-md-line-height);
}
```

The variables include tokens for color, typography, border radius, border width, and shadows. Jonas should replace his sampled values with these references for structural elements such as backgrounds, text, borders, and icons. His own brand colors can stay for accents and identity, while the core UI uses the palette that Claude provides.